The **New scheduled task** dialog creates a Claude Code cloud scheduled task (formerly a routine, in research preview). In a browser, start at claude.ai/code/routines. In the Desktop app's **Code** tab, click **Scheduled**, found in the sidebar, the sidebar's **More** menu, or the tabs in **Your library**. Then click **New task** or **New**. If the Desktop app opens a menu with **Local** and **Cloud**, select **Cloud**. If a menu with **Set up manually** opens, select that option to open the dialog. A full page titled **New scheduled task** may open in place of the dialog.